The image rebuild steps in the archived riv2025-long-horizon-coding-agent-demo apply after code or prompts change. `make show-config` gives the ECR URI, the address of the Docker image repository. Docker is logged in to ECR, and the image is built for `linux/arm64` and pushed. `make update-runtime-env` then picks up the new image and env vars, and `make get-runtime` is checked until it shows `"status": "READY"`, about 15-20 seconds.

```bash
make show-config
aws ecr get-login-password --region us-east-1 | docker login --username AWS --password-stdin <ECR_URI>
docker build --platform linux/arm64 -t <ECR_URI>:latest .
docker push <ECR_URI>:latest
make update-runtime-env
make get-runtime
```